Function names in the Clinical Trial Forecast skill's simulation code are meant to say what each function does in the trial, and every function is to be kept short. The agent writing the code is shown four sample names in an open-ended list:

```
sample_epistemic, simulate_trial, analyze_trial, program_success, …
```

This convention applies to the script `simulate.py` and is set by the simulation brief, the prompt file `prompts/sim_brief.md` in the skill's folder of the anthropics/life-sciences GitHub repository.